Priya builds desktop accounting software on a Windows laptop, and her company has handed her an API key for Amazon Bedrock. She has two questions about Anthropic's terminal coding tool: does it run directly on her operating system, and where does the key go?

Claude Code 1.0.51 answered both. That release added support for native Windows, with one condition attached: it requires Git for Windows. The same version added support for Bedrock API keys, which are supplied through an environment variable:

```
AWS_BEARER_TOKEN_BEDROCK
```

For Priya, using 1.0.51 meant installing Git for Windows first, since native support depended on it, and then placing her Bedrock API key in `AWS_BEARER_TOKEN_BEDROCK` so that Claude Code could use it.